Ingrid's team keeps local copies of product manuals fetched from a Model Context Protocol (MCP) server. She is sketching a future in which agents can also edit and delete those manuals, and she cannot tell when her stored copies should count as stale after such a write.

That question is listed as change notification and caching in the charter of the MCP Filesystems Working Group. The group plans to specify how filesystem operations on Resources interact with four things:

- the `notifications/resources/updated` notification
- `ttlMs`, the time-to-live field
- `cacheScope`, the cache scope field
- the `lastModified` annotation

These are the names Ingrid should look for in the group's Extensions Track SEPs (MCP proposals). The charter states that the interaction will be specified and does not yet give the rules, so her design should leave open how a write affects each of the four.